The `/cwc-setup` command for the Agent Battle workshop (anthropics/cwc-workshops) begins with an environment check. Claude is told to confirm that `PARTICIPANT`, any unique name the participant picks, and `MINECRAFT_EULA` are exported, and not to proceed until both are set:

```bash
for v in PARTICIPANT MINECRAFT_EULA; do
  if [ -z "${!v:-}" ]; then echo "MISSING: $v"; else echo "OK: $v"; fi
done
```

`ANTHROPIC_API_KEY`, the participant's own key from console.anthropic.com, is optional when the environment has SDK OAuth or workload-identity auth.